The manager of a property rental office is tired of copying tenant records into Claude by hand. His software vendor offers a server URL, and he pictures it as a window through which Claude can look at the records without touching them.

Adding that URL creates a custom connector to a remote MCP (Model Context Protocol) server, available on Free, Pro, Max, Ultra, Team, and Enterprise plans. On Team and Enterprise, an Owner adds it for the organization. It can be much more than a window. A remote MCP server hands Claude tools that can read data from applications, create, modify, or delete data, and act on the user's behalf.

Since the service is unverified, he should review tool approval requests carefully. He can also set any tool he doesn't need to **Blocked** at claude.ai/customize/connectors/yours.